**Claude Code gave me a fix that breaks a test. Should I reword my request and try again?**

Rewording isn't the recommended recovery. When Claude Code produces an incorrect result, paste the failing test or the stack trace back to Claude and ask it to address that specific failure. A rephrased request gives Claude the same goal in new words, while the failure output shows what actually went wrong.

Your follow-up message can be as simple as this:

```
This test fails after your change. Fix this specific failure:
<paste the failing test or stack trace here>
```

This follows a broader rule for Claude Code: supplying relevant context, such as real error output, is more effective than elaborate prompting.